**Getting a stress-tested diagram instead of static boxes**

If a request to Claude for a program's causal chain comes back as a static set of boxes with no stress-test, the wording of the prompt is the thing to adjust. That result is typical of a bare "draw my theory of change." Clickable arrows that each reveal an underlying assumption come from pointing Claude's attention at the links between the boxes. The phrase that does this in chat is "where are the weak links."